**`claude mcp add` with `--` and `--env` for local servers**

In Claude Code, `claude mcp add <name> -- <command>` registers an MCP (Model Context Protocol) server that runs on your machine as a local stdio process. It fits setup instructions that give an `npx`, `uvx`, or binary launch command:

```bash
claude mcp add <name> --env <KEY>=<value> -- npx -y <MCP_SERVER_PACKAGE>
```

The double dash marks where Claude Code's own options end. Everything after it, including `-y`, reaches the command that starts the server. Environment variables that the instructions ask for are set with `--env`, positioned after the server name and before `--`.